**Q: I'd rather my plugin install nothing at all. Can I just commit `node_modules` and submit that to the Claude plugin directory?**

Skipping the install is a supported route, but `node_modules` is the wrong way to do it. Ship the code in the plugin either as source or as a bundled file. Validation in the developer portal blocks a `node_modules` folder that sits beside `package-lock.json`.

Once the code is in the plugin folder (the folder with `.claude-plugin/plugin.json`), a local MCP server can start from it directly, with `${CLAUDE_PLUGIN_ROOT}` being the installation directory that Claude Code sets:

```bash
node ${CLAUDE_PLUGIN_ROOT}/server.js
```

Watch the file limits: a non-image, non-font file that isn't under 256 KiB, or a plugin with more than 512 files, is held for a reviewer.